`SESSION_MEMORY_PROMPT` is the prompt string defined in the Claude Cookbook recipe "Session memory compaction", published January 16, 2026, which uses the Anthropic Python SDK with `claude-sonnet-4-6`. It asks Claude to compress a long conversation into a structured summary that lets the work continue afterward. The summary has six headed parts, in this order: User Intent, Completed Work, Errors & Corrections, Active Work, Pending Tasks and Key References.

```text
## User Intent
## Completed Work
## Errors & Corrections
## Active Work
## Pending Tasks
## Key References
```